Before handing a new Zoom integration to the sales team, a QA tester named Farah wants a few fast tests that tell her whether the receiving server basically works.

The Zoom plugin's webhooks runbook, part of Anthropic's knowledge-work-plugins repository, offers three quick probes. First, a local test payload should verify the signature path, the code that checks the `x-zm-signature` header. Second, a Zoom test event should reach the endpoint and be logged. Third, the logs should show no repeated non-200 responses.

Farah can run them in that order: send a local payload through the signature check, trigger a test event from Zoom and find it in the log, then scan the log for recurring responses other than 200. The probes belong to a preflight meant to catch common webhook failures before deep debugging.